Who can see an environment depends on one of two settings reported by the Anthropic Terraform provider. An environment that only its owning account can see is marked "account", and one that all accounts can see is marked "organization". No other values are available. In the `items` of the `anthropic_beta_environments` data source, this visibility is held in the attribute `scope`.